# Four assumptions to drop in your first week with the advisor tool

Welcome to the agent team. Our service calls the Messages API with the advisor tool, which is in beta on the Claude API, Claude Platform on AWS and Claude Models on Google Cloud (Anthropic managed). The executor model does the task and consults an advisor model for a plan. Newcomers tend to carry over four habits that don't fit.

**"`input_tokens` is the size of my prompt."** Each top-level `usage` field, `output_tokens` and `cache_read_input_tokens` included, adds up all executor iterations. Later iterations re-send the conversation with earlier output in it, so the input sum exceeds every individual prompt. Iterations of 412 and 1,348 input tokens report 1,760, and outputs of 89 and 442 report 531. The advisor's 823 input and 1,612 output tokens in that same response are visible only in `usage.iterations`.

**"A silent stream is a dead stream."** During an advisor call you should expect nothing but SSE `ping` keepalives, about one every 30 seconds. Brief calls might show none.

**"I told the executor to consult, so it did."** Prompting is what we use when `tool_choice` can't force the call: the mid-conversation nudge for non-Opus executors, and a separate prompting approach for Opus executors. Neither guarantees a call, so track how often one happens.

**"The executor's arrangements cover both models."** A task budget on the executor is not reduced by advisor tokens. A Priority Tier commitment on the executor model stops at that model, and advisor calls get Priority Tier only with a commitment on the advisor model too.